Rori, the Claude-based math tutor from Rising Academies, tailors learning to a student's actual ability rather than nominal grade level. Product Manager Owen Henkel said, "There's robust evidence that teaching students at their current level, with practice opportunities and immediate feedback, is highly effective." He described the method as "one of the few approaches that consistently works."